**Q: I already set `display` on `thinking`. Where does the option go that lets an edited Claude Opus 5.6 conversation continue, and is once enough?**

Put `block_binding` inside `thinking`, next to `display`:

```json
{
  "thinking": {
    "type": "adaptive",
    "display": "summarized",
    "block_binding": { "prefix_mismatch_behavior": "drop_block" }
  }
}
```

Also send the header `anthropic-beta: thinking-binding-controls-2026-08-01`. Once isn't enough: change each of the conversation's remaining requests.

The setting affects thinking blocks that fail the prefix check, meaning that the system prompt, tools, or messages before them changed. The Claude API drops those blocks, and the request succeeds without the reasoning they held. Treat `"drop_block"` as a stopgap, because dropping blocks can raise output tokens.